**Claude Tag in a public channel**

With Claude Tag, people bring Claude into a conversation by tagging `@Claude`. A public channel is where to do this when the job calls for the team's tools and when colleagues should be able to see the work, correct it, and carry it on. Whatever Claude learns there benefits everyone in that channel, which makes the public channel the right pick whenever more than one place would serve.

Three things define what Claude has to work with in a public channel.

*History.* Claude can read everything posted in the channel, including messages that predate the moment it was added. Its view does not extend to anyone else's private channels or direct messages (DMs), which it cannot read from there.

*Tools.* A channel can be linked to tools the team already uses, such as GitHub, Google Drive, a CRM, or the team calendar. These links are called connections, and Claude can use any tool connected to the channel. Whoever manages Claude Tag for the channel chooses and sets up the connections, and they behave identically for every person who asks there. That manager is also the person to approach when a tool is missing.

*Steering.* Anyone in the channel can shape Claude through the channel's instructions and through corrections. When one person makes a request and a colleague replies in the thread with a fix, Claude takes the fix. A DM cannot offer this.

Taking part does not depend on having signed up for Claude. By default, a person needs no Claude account to tag Claude in a channel, because the organization covers the work.